**429 and 503 from the Safety Cases API: retry, then look further**

Both 429 and 503 call for retrying the Safety Cases API request later. On Claude Platform on AWS or Claude Models on Google Cloud (Anthropic managed), also keep message reads (requests to read a flagged message) within their rate limit. A 503 that keeps recurring on a message read needs more: check the workspace's customer-managed key if it has one, and investigate the message another way if it remains unreadable.